`none` is the authless auth option for a remote MCP app in the Claude connector directory. The directory checklist of the `build-mcp-app` skill (`mcp-server-dev` plugin) says that it is valid for public-data servers, and that in this setup the server holds any upstream API keys. For the stage when the authless endpoint is public, the checklist refers readers to `abuse-protection.md`, which gives rate-limit and IP-tiering guidance.